**Refusal handling in the thread helper**

The SDK thread helper, which runs message threads (beta) on Claude's Messages API, discards refused turns. Your code still receives the response with `stop_reason: "refusal"` in the normal way. The helper then takes back whatever messages were passed to that call, and its next turn opens a fresh thread built on the conversation as it stood before the refused turn. Streaming follows the same rule: if you quit reading a stream once it has shown `stop_reason: "refusal"`, the helper counts the turn as refused.